**Solutions and practice support through Claude**

To "simplify complexity, strengthen client outcomes and grow what matters for your business" is what Invesco says its solutions and practice support can help an advisor do. The company makes this statement on a Claude marketplace page, where it invites advisors to connect with Invesco for both kinds of help. The plugin that the page describes, and that offers this connection, is Invesco for Advisors.